A ski-resort operator runs its lift-maintenance agent on hosted Claude Managed Agents, and the lead developer has been asked a blunt question: what would running the server ourselves add that we can't get today?

Four optional features exist only on a self-hosted Claude Managed Agents server:

- **Choice of inference provider** sends model calls to the Claude API, a cloud provider, or your own model gateway.
- **Single sign-on** accepts tokens from your OpenID Connect identity provider and assigns roles by group. The server API key still works.
- **Secret manager** puts the secrets of new vault credentials in your own secret manager instead of the database.
- **Agent tokens** are short-lived, signed tokens sent with an agent's MCP calls, so the receiver can verify the caller.

The hosted service has none of the four. To request access to self-hosting, contact your Anthropic account team.